**Troubleshooting: Claude Managed Agents code in PHP that won't get as far as a session**

**Symptom: `::with()` calls written without `type:` don't work.**
The Anthropic PHP SDK builds typed parameters through static `::with()` methods. A session's agent reference is one example:

```php
BetaManagedAgentsAgentParams::with(id: $agent->id, version: $agent->version)
```

Check which SDK release is installed. Calls in this style, with no `type:` argument, assume version 1.0.0 or newer, while older releases demand `type:` on most `::with()` calls. Either move to 1.0.0+ or supply the argument. For the agent reference there is also an untyped alternative, `agent: $agent->id`, which involves no `::with()` call but doesn't state a version.

**Symptom: the project has the SDK but was set up without Guzzle.**
The install command names both packages, so run it in full:

```bash
composer require "anthropic-ai/sdk" "guzzlehttp/guzzle"
```

**Symptom: the client has no credentials, or not the ones you intended.**
A client built with `new Client()` (class `Anthropic\Client`) depends on its surroundings for credentials. Confirm that `ANTHROPIC_API_KEY` or `ANTHROPIC_AUTH_TOKEN` is set, or that `ant auth login` has created a profile. If the process truly must use one particular key, pass it directly:

```php
$client = new Client(apiKey: 'your-api-key');
```

Reserve that form for such cases. During local development the no-argument constructor remains the better default, and keys shouldn't be hardcoded.